# Annotated Listing: A Fast Claude Opus 5.5 Call With a Standard-Speed Backup in Python

This program uses the Anthropic Python SDK to ask Claude Opus 5.5 a question in fast mode. If the request is refused, client-side fallback sends it to Claude Opus 4.8 at standard speed.

```python
from anthropic import Anthropic, BetaRefusalFallbackMiddleware

client = Anthropic(
    middleware=[
        BetaRefusalFallbackMiddleware([{"model": "claude-opus-4-8", "speed": None}]),
    ],
)

response = client.beta.messages.create(
    model="claude-opus-5-5",
    max_tokens=1024,
    speed="fast",
    messages=[{"role": "user", "content": "What makes a C string copy unsafe?"}],
)
print("Served by", response.model)
```

**The middleware argument.** `BetaRefusalFallbackMiddleware` receives the list of fallback entries and is attached when the client is created.

**`"speed": None`.** Python's `None` is the null speed, and it takes `speed` out of the retry. Without it, the retry would go out at `"fast"`, which a model with no fast mode answers with a 400 error.

**The last line.** `response.model` identifies the model that served the answer. Speed is reported separately, in `usage.speed`. If you convert the call to streaming, `usage.speed` stays at the value from the first event, and nothing in the stream reveals the speed of a fallback model that steps in afterward.

**A platform caution.** When client-side fallback runs on Claude Models on Google Cloud (Google managed), leave out the `fast-mode-2026-02-01` beta. Fast mode has no need for it on that platform. A standard-speed request sent with the beta returns a 400 error, and the middleware would repeat the beta on its retry.